No key belongs in your secrets store for calling Claude Models on Google Cloud (Anthropic managed), because every request authenticates with Google Cloud credentials. That holds for ordinary API traffic and for administrative work alike. Workspace management from code is still possible under this model: it goes through the Admin API, which is supported for that purpose. What's missing is the credential type, since Admin API keys, along with all other API keys, don't work on the offering.